**Data freshness of Get Skill Usage**

The Claude API endpoint `GET /v1/organizations/analytics/skills`, available on Claude Enterprise plans with a `read:analytics` API key, does not serve skill usage in real time. Data is typically available with a 1-day lag, and the exact lag varies by query. Figures that have been returned may still be revised by a few percent over the following days. When a request asks for a date that is too recent, the error names the latest available day.